**`MCP_SANDBOX_FULL_ADDRESS` and `MCP_APP_ORIGIN_FULL_ADDRESS`**

`MCP_SANDBOX_FULL_ADDRESS` gives the MCP Inspector web backend the public URL of its MCP Apps sandbox proxy. `MCP_APP_ORIGIN_FULL_ADDRESS` gives it the public origin that app documents are served from when an MCP App declares `_meta.ui.domain`. Both environment variables are meant for running the Inspector behind a reverse proxy.

```bash
MCP_SANDBOX_FULL_ADDRESS=https://sandbox.example.com \
MCP_APP_ORIGIN_FULL_ADDRESS=https://apps.example.com \
mcp-inspector --web
```